**`/workspace` data on Kubernetes and Docker Compose**

`/workspace` holds a session's files in self-hosted Claude Managed Agents, and those files can linger on both container platforms.

- **Kubernetes:** the session's `/workspace` volume can stay after the session is deleted.
- **Docker Compose:** each session's files sit in a volume on the Docker host until the stack removes that volume. No volumes are removed while the stack is stopped.

On Docker Compose, the files are readable by everyone in the host's `docker` group, and that includes clones of private repositories.